`session_creation_rejected_error` is what a scheduled deployment records on Claude Platform on AWS when its model is retired. Scheduled deployments, a beta feature of Claude Managed Agents, start agent sessions on a cron schedule. On AWS the affected deployment stays active, and each scheduled trigger writes a run with this error type. The failures go on until the agent is updated and the deployment is moved to the agent's latest version, by passing the same agent ID in `agent`.